**`/logout` in Claude Code and local session data**

The `/logout` command in Claude Code doesn't delete session data from the developer's computer. Data that local sessions stored there, such as transcripts and prompt history, is still present after the command runs:

```
/logout
```

An IT or security administrator offboarding a developer from a HIPAA-ready Claude Enterprise organization can't count this command as cleanup. Wiping the computer with a device management tool is the way to remove all of the local session data.